The `VideoCanvasManager` class, from the Zoom plugin's Windows Zoom Video SDK example in Anthropic's `knowledge-work-plugins` repository, stores self video apart from remote video. For the local user it keeps one window handle and one canvas pointer. For remote users it keeps two `std::map` members, both keyed by `IZoomVideoSDKUser*`: one maps a user to a window (`HWND`), and the other maps a user to an `IZoomVideoSDKCanvas*`.

```cpp
// Self video
HWND m_selfVideoWindow;
IZoomVideoSDKCanvas* m_selfCanvas;

// Remote users: user -> window mapping
std::map<IZoomVideoSDKUser*, HWND> m_userWindows;
std::map<IZoomVideoSDKUser*, IZoomVideoSDKCanvas*> m_userCanvases;
```